**`url_policy` (browser toolset, Anthropic Python SDK)**

`url_policy` is an option of `browser_toolset_20260801`, the browser toolset used through `client.beta.messages`. It is a function of the form `(context, url) -> None` that checks the address of each `navigate` call before the call reaches your driver, the class that controls the browser. With no policy, `navigate` is not checked, so pass one before running a driver against anything but a throwaway profile. Its view is limited to the address the model asks for: redirects, subresources and navigations started by a page never reach it.

```py
def my_policy(context: BetaURLContext, url: str) -> None:
    if url != "https://example.com":
        raise ToolError("blocked: address not allowed")

browser = MyBrowser(backend, url_policy=my_policy)
```